A technical writer is assembling a timeline for a training course on working with Claude. A colleague remembers that Anthropic once shipped something that helped people who were staring at a blank box with no idea how to write their instructions, but he cannot recall what it was, when it appeared, or where it lived.

The tool was Anthropic's prompt generator. Anthropic released it on May 10, 2024, and made it available through the Developer Console. That date and location come from a reference answer in the evaluation set of the Claude Cookbook's Retrieval Augmented Generation guide, published July 2, 2024. Another reference answer in the same set named the Developer Console with its prompt generator, alongside the Claude Cookbooks, as an interactive way to learn Claude's capabilities. The writer's timeline entry reads: prompt generator tool, Developer Console, May 10, 2024.